**Can I drop `event_name` if my rule already pins the main branch?**

*Our Claude Platform workload identity federation rule for GitHub Actions matches `"ref": "refs/heads/main"`. The extra `"event_name": "push"` claim seems redundant, since only our team touches main, and I'd like to tidy it up.*

Leave it in. Outsiders can start some other event types on main, so a branch condition alone would let jobs from those events match the rule. The claims in the rule's `match` should keep both entries:

```python
"claims": {"repository_id": "<repo-id>", "repository_owner_id": "<owner-id>",
           "ref": "refs/heads/main", "event_name": "push"}
```

Even with both, the rule does not single out one workflow: any job that a push to main starts will match it. For that reason, you also need to protect the main branch in GitHub.